**`helm upgrade` came back clean after I deleted the tunnel's stored CA. Can I bounce the deployment now?**

Run one check first. When you replace a certificate authority (CA) that setup created for a Claude Enterprise MCP tunnel, the stored CA must have signed the stored server certificate. These commands test that and chain the restart behind the test:

```bash
kubectl -n mcp-tunnel get secret mcp-tunnel -o jsonpath='{.data.ca\.crt}' | base64 -d > ca.crt
kubectl -n mcp-tunnel get secret mcp-tunnel -o jsonpath='{.data.tls\.crt}' | base64 -d |
  openssl verify -no-CApath -no-CAstore -CAfile ca.crt &&
  kubectl -n mcp-tunnel rollout restart deployment/mcp-tunnel &&
  kubectl -n mcp-tunnel rollout status deployment/mcp-tunnel
```

Pick your working directory with care, since the first line replaces any `ca.crt` already there. `OK` means you can continue. With any other result, stop and revoke nothing. Substitute your install's name if it isn't `mcp-tunnel`.